**I've got a long technical manual. Does PDF Tools have to read the whole thing in one go?**

No. PDF Tools, the Claude marketplace plugin, offers smaller operations in place of what its listing calls "one brittle all-document operation." Page-bounded reads cover specific page ranges, and text search returns snippets marked with page numbers. It can also render a full page, or only a bounded region of one, as an image. The matching tools are `read_pdf_pages`, `search_pdf_text`, `render_pdf_page` and `render_pdf_region`. With a long manual, you could search for a term, note the page numbers in the snippets and then read only those pages.